**Q: Which version of a session's files do we get after re-upgrading: the ones from before the rollback, or what agents wrote since? We're on 0.16.x of self-hosted Claude Managed Agents, Docker Compose.**

You get the files from before the rollback. Releases 0.16.x and earlier don't mount session volumes, so the earlier files stay on disk outside `/workspace`, and new files last only until the sandbox stops. Upgrading again returns the earlier files to `/workspace` as they were before you rolled back.

That holds for sessions that weren't archived, deleted, or lost in a database restore. For sessions in those three groups, the upgrade deletes the volumes, even with idle cleanup off, so copy those volumes before you upgrade.